**Questions and answers on the beta Compliance API's Review endpoints**

*Which endpoint shows the message that Anthropic flagged?*

On the Claude platform, the beta Compliance API's Get Review Item endpoint does this, at `GET /v1/compliance/review/items/{item_id}`. A review item is a message that Anthropic flagged for the organization to review, and the endpoint returns it with its request and its response.

*When is the `anthropic-user-profile-id` header needed?*

Get Review Item calls for this header if the flagged message was recorded with a user profile. The header's value is the ID of that profile.

*How is a single notice retrieved?*

Get Review Notice reads one review notice. The request is `GET /v1/compliance/review/notices/{notice_id}`, with the notice's ID in place of `{notice_id}`.

*What happens to a case after a response is sent?*

It closes. Respond to Review Case, at `POST /v1/compliance/review/cases/{case_id}/respond`, carries the caller's conclusion on a review case, and that response is what closes the case.

*Can a closed review case be opened again?*

No. A closed case can't be reopened, so the conclusion should be settled before the `POST` request goes out.

*What does `BetaComplianceReviewOrder` represent?*

It is a sort direction, and it takes one of two strings. Choosing `"asc"` puts the oldest first, while `"desc"` puts the newest first.